**Q: I've made the workload identity pool for Claude Tag. What kind of provider goes in it, and how do I map the claims?**

Add an OpenID Connect (OIDC) provider to the pool with these two settings:

```text
Issuer URL:         https://identity.anthropic.com/agents
Attribute mapping:  google.subject = assertion.sub
```

The mapping makes the Claude Tag token's subject, which names your organization and one agent (Claude's identity in one Slack channel), the subject Google uses for the federated identity. Leave allowed audiences at Google's default. Also set an attribute condition on `assertion.sub`: Google doesn't require one, but without it, agents of every other Claude Tag organization can authenticate to your pool, since all organizations' tokens share that issuer.